Keeping a Zoom integration under its API rate limits comes down to five habits: store GET results in a cache, let webhooks deliver events rather than polling for them, batch work through list endpoints, take Quality of Service data from the push-based QSS, and spread requests out instead of bursting them. These five are the best practices named in the REST API rate-limits reference of the Zoom plugin, found under partner-built/zoom-plugin in Anthropic's knowledge-work-plugins repository.